Priya has just inherited a desktop app that embeds Zoom meetings, and something in it is broken. She has an afternoon free and wants a quick sanity pass before she starts stepping through code line by line.

The partner-built Zoom plugin in Anthropic's knowledge-work-plugins GitHub repository has a file for this moment: the Meeting SDK Electron 5-Minute Preflight Runbook, at `skills/meeting-sdk/electron/RUNBOOK.md`. Its opening instruction is "Use this before deep debugging." It walks through the integration surface, credentials, lifecycle order, event handling and cleanup, then offers quick probes and a short decision tree for Zoom Meeting SDK apps built on Electron.

The runbook describes itself as a recommended operational convention, not a required skill file. The entrypoint of the skill remains `SKILL.md`, so Priya treats the runbook as an optional checklist that sits beside it.